"Fix ONE meaningful constraint" is the sweet spot offered to scientists deciding how much of a project to pin down. The advice sits between two failures: a project with too many fixed parameters is brittle, and one with too few leads to paralysis. Anthropic's scientific-problem-selection skill, included in the Bio-Research plugin, calls this trade-off the "Parameter Paradox".